When a CAD variant fails to rebuild, an engineer has to tell two cases apart: the design genuinely doesn't work at that extreme, or the failure comes from the way the model was built. Deciding requires the specific feature and the specific reason; a note saying only "failed to regenerate" is hardly more useful than no row at all. In Anthropic's Claude for Manufacturing plugin, the design-space-explore skill therefore puts the failing feature and its cause, where the tool reports them, into `status_detail` and marks the row:

```
status: regeneration_failed
```